A podcast platform uses two models: Claude Opus 5.6 writes show notes and Claude Haiku 4.5 tags episodes. After a developer adds `inference_geo="us"` to a shared request helper, show notes keep working while each tagging call comes back with a 400 error.

The service runs on Claude Platform on AWS, the Anthropic-operated offering accessed through an AWS account. There, `inference_geo`, the parameter that sets the geography where inference runs, is supported on Claude 4.6 and later models. An earlier model such as `claude-haiku-4-5` answers a request containing it with a 400 error.

The developer has two ways out. The helper can leave `inference_geo` off calls to models older than Claude 4.6. Or the tagging job can move to a model that is 4.6 or later, such as Claude Sonnet 4.6 (`claude-sonnet-4-6`), and keep the parameter.